A team running a sales-email product on six replicas copies Anthropic's sample code for renewing customer tokens and asks what remains to be written.

The full refresh sample for Linked billing in Claude Platform OAuth (beta) leaves three things to the developer:

* A lock that all replicas share, because the sample's own lock doesn't reach other replicas.
* Waiting and resending after a `429` or a `503` refusal (a `retry-after` header plus top-level `"type": "error"`), which the sample reports as an error.
* Pausing other customers' refreshes on every replica after a lost refresh.

The storage functions are yours too. In the Python version they are stubs to implement for your own secret store, where `ConnectionTokens` is the sample's record of a customer's tokens:

```python
def load_tokens(connection_id: str) -> ConnectionTokens:
    raise NotImplementedError("Read the tokens from your secret store.")


def save_tokens(connection_id: str, tokens: ConnectionTokens) -> None:
    raise NotImplementedError("Write the tokens to your secret store.")
```